Every request from an old crossword-clue generator comes back as a 404 `not_found_error`, and its maintainer has tried lowering the model ID from `claude-1.3` to `claude-1.2`, then to `claude-1.1`, hoping that an earlier release still answers.

None of them will. Anthropic retired all four Claude 1 models, `claude-1.0`, `claude-1.1`, `claude-1.2` and `claude-1.3`, on November 6, 2024. Retired means no longer available for use, and on the Claude API the Messages API answers a request for a retired model with that 404 error.

Each of the four has the same recommended replacement, `claude-haiku-4-5-20251001` (Claude Haiku 4.5). The maintainer sets that ID as the model and tests the clues that it writes before shipping. November 6, 2024 is the date for Anthropic-operated platforms; partner-operated ones such as Amazon Bedrock set their own retirement schedules.